**One of our service accounts has an explicit membership entry in the default workspace. What does it end up with after I delete that entry?**

It falls back to the implicit `workspace_user` membership. In the Claude API, deleting an explicit default-workspace row with Delete Service Account Workspace Member (`DELETE /v1/organizations/workspaces/{workspace_id}/service_accounts/{service_account_id}`) removes only that row. The service account stays in the default workspace under the implicit membership.

Sending the same request a second time won't push it out. At that point the DELETE targets the implicit membership, which returns 200 as a no-op while the membership persists. This endpoint can therefore drop an explicit default-workspace entry, but it doesn't remove the account from the default workspace. The call requires an `org:admin` OAuth access token, not an Admin API key.